Turning thousands of citizen suggestions into credible government policy was the challenge facing a small team quoted on Anthropic's Claude for Nonprofits page. It built a tool that takes feedback arriving by WhatsApp, voice notes and forms and produces clustered, traceable reports, which show governments the individual voices as well as the aggregate. The team said its fast prototyping and iteration on that tool were helped by Claude Code.